**Q: Am I remembering correctly that Lokalise first turned to AI for speed and price, and the focus on quality came afterward?**

That matches the account of Etgar Bonar, CMO at Lokalise, in the case study on claude.com. He said: "Our journey with AI started with helping customers get translations faster and more cost-effectively, but we soon realized that quality matters just as much." According to the case study, this insight led Lokalise to build an AI-driven localization process that bridges the gap between machine and human translation without compromising efficiency. Lokalise is a localization platform that helps global software teams deliver content in multiple languages, and it uses Claude to power its AI translation engine.